Some weeks Daniel reviews data terms that customers send his company, and other weeks he sends terms to vendors. As commercial counsel he takes opposite positions in each case, and he worries that an assistant will argue the wrong side.

The privacy-legal plugin in Anthropic's claude-for-legal repository asks about this during its cold-start interview, the first-run setup. It wants to know whether the company is mostly a controller (its own users, its own purposes), mostly a processor (customers' data, the customers' purposes), or both.

The answer feeds `/dpa-review`, the skill that reviews a DPA (data processing agreement). That skill auto-detects which side of the DPA the user is on and applies the matching half of the playbook. Daniel can answer "both", and the interview asks for his positions on each side.